**When I pull state tax data into a comparison, a blank that gets read as 0 ruins the result. My understanding is that AdvisorWorld Reference Data avoids that. Correct?**

That matches what its Claude marketplace listing says. AdvisorWorld Reference Data, a plugin for U.S. state income, estate, and inheritance tax reference data, is described as keeping five kinds of values distinct from one another: missing, uncited, unverified, pending-final, and not-applicable. The listing states that these values "remain distinct and are never silently treated as zero." By that description, a field with no data is not merged with a field that does not apply, and neither one is quietly turned into a zero in a comparison between states.